# Precompute compaction in Claude Code

When a conversation's context fills up, Claude Code's automatic compaction replaces the conversation with a summary. Writing that summary takes time. Precompute compaction moves the work earlier: Claude Code can prepare the summary in the background while the context still has room, so the user waits less once automatic compaction runs. The trade-off is usage, because each background summary is counted toward it.

## Availability

Three conditions decide whether precompute compaction can run:

- **Plan:** Pro, Max, Ultra, or Team.
- **Session type:** an interactive terminal session, a background session, or a local, SSH, or WSL session in the desktop app.
- **Feature flags:** feature-flag fetching is required.

## The setting

`precomputeCompactionEnabled` is a Boolean that any settings file accepts, whether user, project, local, or managed.

| Value | Effect |
| :- | :- |
| unset (default) | On for Pro, Max, Ultra, and Team plans in the sessions where it is available |
| `true` | Claude Code can write the summary in the background where the feature is available |
| `false` | Claude Code writes the summary when the conversation compacts |

The default has changed over time: from v2.1.219 until v2.1.283 it was `false`.

## Turning it off

```json
{
  "precomputeCompactionEnabled": false
}
```

In a terminal session, `/config` may show a **Precompute compaction** row. If the row is there, the feature can be turned off from it.

The value `false` has a side effect outside the terminal. In the VS Code extension's chat panel and in the desktop app, it also disables idle compaction, which is the compaction of a long conversation that the user has left idle.